**Q: I always use 465 for secure mail. Why does my self-hosted Managed Agents server complain about it?**

Port 465 isn't accepted for the mail settings that risk detection emails use on a self-hosted Claude Managed Agents server. With `mail.port` set to 465, the server log contains this text:

```text
mail.port: 465 is a port for TLS from the first byte
```

Change `mail.port` to `587`, and then restart the server. You can also see this message with the `check-mail` command, which shows mail settings errors. If you later get `the server does not offer the upgrade`, that is a separate problem: you need a mail server or port that offers STARTTLS.